Compliance API access is provisioned apart from analytics access. Anthropic offers two analytics APIs, the Claude Enterprise Analytics API and the Claude Code Analytics API, which return aggregated usage and cost figures. That family uses different keys from the Compliance API, which returns per-event records under `/v1/compliance/*`. Setting up one family therefore does not set up the other, and an organization that uses both provisions each of them.